Mei has a small TypeScript widget that displays the server time inside a chat. Now she wants it to write log messages and open a link, and guessing method names in her editor is getting her nowhere. Her MCP App, an interactive UI built on the MCP Apps extension of the Model Context Protocol, begins like this:

```typescript
import { App } from "@modelcontextprotocol/ext-apps";

const app = new App({ name: "Get Time App", version: "1.0.0" });
app.connect();
```

The `App` class handles communication with the host, and it also has methods for logging, opening URLs and updating the model's context with structured data from the app. Mei should look them up in the MCP Apps API documentation at https://apps.extensions.modelcontextprotocol.io/api/, which is the full SDK reference with the API details for developers building MCP Apps.